A freelance recruiter uses a small web tool that a contractor built for her. It lets her sit in on video interviews hosted by the companies she works with, and those meetings belong to the clients' Zoom accounts rather than the account behind her app. The contractor wants to know whether such meetings need anything extra.

The `zoom-meeting-sdk-web` skill, part of the partner-built Zoom plugin in Anthropic's knowledge-work-plugins repository, carries a notice on this point labeled March 2026. It says: "Apps joining meetings outside their account will require an App Privilege Token (OBF) or ZAK token." The skill also lists missing OBF/ZAK requirements for meetings outside the app account as a common failure point.

In the Client View of the Zoom Meeting SDK for Web, both tokens are parameters of `ZoomMtg.join()`. The App Privilege Token goes in `obfToken`, and the ZAK token goes in `zak`.